# Smoke test for a custom sandbox image in self-hosted Claude Managed Agents

Teams that build their own sandbox image for self-hosted Claude Managed Agents can catch several setup mistakes with one short session. Start a session that has a repository and the `bash` tool, ask the agent to list the repository's files, and read the outcome.

**Outcome 1: the call never returns.** The worker, which is the process that runs tools like `bash`, probably isn't polling this session's environment. A reply from Claude proves nothing here, because replies come through without a worker. The session waits at the first call that needs one, reports no error, and moves on when a worker runs that call. If the session uses memory stores, a failed mount is another reason for a stall.

**Outcome 2: the call returns, but the repository isn't there.** Two explanations exist, and the session's events separate them.

- A `session.error` event points to a failed clone. Fix the cause that the event names.
- No error points to the image. The script `cma-with-repositories` clones the session's repositories, and the image has to run it before the worker.

**Outcome 3: the call is denied and no approval prompt appears.** With the `always_ask` permission policy, the server denies commands that contain invisible or control characters instead of prompting, since some of those characters can hide text. Test commands with Windows line endings or pasted non-breaking spaces are likely to trigger this. When a command needs such characters, have the agent write them as escape sequences.

**Outcome 4: the files are listed.** A worker ran the call and the repository was cloned.